A ferry operator's C# service alerts on failed tool results from its timetable agent. One morning the agent answers without any sailing data, yet no alert fires.

The agent uses a workload authorization grant (`wag` credential), a Claude Managed Agents beta feature for calling an MCP server under the agent's own identity. When Anthropic can't get a valid token, or the MCP server rejects it, the report depends on when the failure happens.

* **While connecting to the server:** the session emits `session.error`, and the turn carries on without that server's tools.
* **During a tool call:** the session emits `agent.mcp_tool_result` with `is_error` set. The field is `IsError` in C# and Go, and `isError` in Java and PHP.

The ferry service watched only the second case. It needs to handle `session.error` events as well.